**I just installed the SonarQube plugin from the Claude marketplace and I'm new to all this. What do I do first?**

Run the setup command:

```
/sonarqube:integrate
```

This slash command walks you through setting up SonarSource's SonarQube plugin after installation. The walkthrough covers three things: installing the CLI, authenticating, and wiring up the MCP Server and the hooks. The SonarQube CLI, the MCP Server and the hooks are all among the components included in the plugin. You will also need a SonarQube instance, which can be Server, Cloud or Community Build. After the setup is done, you can move on to other slash commands such as `/sonarqube:quality-gate`.